**Continuing a conversation from its cached prefix in Mods**

Authors of Claude Code Mods can continue a conversation from its cached prefix as of version 2.1.339 (December 7, 2026). That release extended `$.model.complete` and `$.model.stream` alike, giving each of them messages and tools along with one new option. The option that picks a conversation up from the cached prefix is called `from`.